**Q: I approved a custom tool call before disconnecting, yet after reconnecting it still says `ask`. Did my approval get lost? Should I confirm again?**

Seeing `ask` doesn't mean that the approval was lost. In a Claude Managed Agents session with async tools (beta, header `managed-agents-2026-04-01`), a custom tool call that you already allowed keeps showing `ask` in `evaluated_permission` (`evaluatedPermission` in Java and PHP, `EvaluatedPermission` in C# and Go).

Send no second confirmation. Run the tool and return a custom tool result with a `user.custom_tool_result` event. Before running it, check your own record of started calls. If the call is recorded there, don't start it again, and send its result when you have it.